**`write`, `edit` and `bash` against a read-only memory store**

`write` and `edit`, the agent's file tools in a self-hosted Claude Managed Agents (beta) sandbox, refuse to change anything under the directory of a memory store attached with `access: "read_only"`. Their refusals come back as tool errors, and no other memory error ever reaches the agent. `bash` is the exception: its edits are not blocked on the local disk, but they are never synced, and the next remote change overwrites them. Nothing uploads from such a directory, and the memory-store endpoints turn down writes authenticated with the session's per-session `secret`.